The Meeting.ai connector for Claude limits what Claude can see according to the connected account. Claude sees only the meeting notes that the user's own Meeting.ai account can access. If a set of meeting notes is not accessible to that account, it is not visible to Claude through the connector either, so the account's access marks the boundary.